**I'm scripting credential creation over raw HTTP. Which endpoint and headers does a `wag` credential need on self-hosted Claude Managed Agents?**

A `wag` credential is the vault credential for workload authorization grants (beta). Send a JSON body with `display_name` and `auth` to your vault's credentials path:

```bash
curl -sS --fail-with-body "$ANTHROPIC_BASE_URL/v1/vaults/vlt_011CZkZDLs7fYzm3hXhGLUvx/credentials" \
  -H "x-api-key: $ANTHROPIC_API_KEY" \
  -H "anthropic-version: 2026-10-21" \
  -H "anthropic-beta: managed-agents-2026-04-01,self-hosted-2026-12-01" \
  -H "content-type: application/json" \
  -d '{
    "display_name": "Tickets",
    "auth": {
      "type": "wag",
      "mcp_server_url": "https://mcp.example.com/tickets",
      "scope": "tickets:read"
    }
  }'
```

Swap in your own vault ID. The version header is `2026-10-21`, and the beta header names both betas. If your self-hosted server uses single sign-on, drop the `x-api-key` header and send `Authorization: Bearer <token>` in its place.